**wallets.txt in tres-erp-rule-suggestions**

`wallets.txt` is one of the data files that the `tres-erp-rule-suggestions` skill (TRES Finance plugin for Claude Code) has Claude create. It is built from this GraphQL query:

```graphql
query {
  internalAccount(limit: 500) {
    totalCount
    results { id parentPlatform identifier name tags }
  }
}
```

If `totalCount` is greater than 500, Claude paginates with `offset`. The file starts with a `WALLETS (N total):` header, and each wallet follows as `<parentPlatform>:<identifier> (<name>) [tags: ...]`.